# Scripting the startup checks before an upgrade

A self-hosted Claude Managed Agents sandbox on Kubernetes refuses to start when it can connect to an address that should be blocked. Installs whose `egress.mode` is `closed` or `gateway` can rehearse those checks ahead of an upgrade.

Choose a sandbox pod that is running and in which no session has run a command. This Bash loop tests the two LocalDNS addresses of Azure Kubernetes Service (AKS) on port 53:

```bash
POD=<pod-name>
for address in 169.254.10.10 169.254.10.11; do
  echo "testing $address"
  kubectl -n cma exec "$POD" -c worker -- nc -z -w 3 "$address" 53 && echo reachable
done
```

Extend the loop until it covers each address and port that your mode's checks test, such as `1.1.1.1` on ports 53, 80, and 443.

Every probe ends in one of three ways:

1. **`reachable` appears.** The startup check would fail.
2. **`kubectl` reports an exit code and nothing more.** The address is blocked.
3. **An error names the pod or `nc`.** The probe never ran, so it says nothing about blocking.

A script that only searches for `reachable` treats the third outcome like the second, so read the errors too.

The example addresses matter on AKS because LocalDNS, a DNS proxy on each node, might be switched on automatically. In `closed` and `gateway` modes, a sandbox that reaches it doesn't start. Those modes need LocalDNS off in every pool that can run sandboxes or the egress gateway, the `cilium` policy engine, and extra setup described in the release archive's documentation. A `calico` or `azure` cluster stays on `egress.mode: publicInternet`.